Step 2 of the written-consent skill in Anthropic's claude-for-legal repository searches for precedent. When a consents repository is connected, Claude is told to look for the closest prior consent by action-type keyword, for example "officer appointment", "equity grant" or "bank authorization". It then returns the most recent matching consent. If several close matches exist, it instead lists each one with its title or description and date and asks the user which is closest, or whether to use the most recent.